**Q: What does `EnvironmentWorker` actually handle? And is there a sync version?**

An `EnvironmentWorker` is what `client.beta.environments.work.worker(...)` returns in the Anthropic Python SDK. It runs a managed agent's tools locally against a self-hosted environment. The worker polls the environment for work, and for each session it does three things: it sets up the workdir (the working directory) and skills, runs your tools, and keeps the work item alive until the session is done. Sending heartbeats for the work item is its job, so you don't write that part.

There is no sync version. The worker is async only, so build it from an `AsyncAnthropic` client and `await` it. When you have already claimed a single item, `worker.handle_item(...)` does the same work for that one item.